**Q: Getting `the session was stopped and nobody has sent input since` from my Claude Code mod. What broke?**

That reason, whether it shows up in a result or in an error from the Claude Code mods API, means the user stopped a running turn, for example with Esc or **Stop**. Following such an interruption, Claude Code refuses a mod's calls that start new work in the session. The refusals last until the user's next input, such as a message typed at the prompt.

Check your version if you depend on this behavior. With the exception of `$.prompt.submit` and `$.command.run`, this handling of calls and background work after an interruption requires Claude Code v2.1.304 or later.

Refused calls aren't repeated for you, so keep the arguments and try again from a `turn.complete` hook.